Messages in the Claude API beta Messages API can be represented by a summary that takes their place. The summary text is stored in `content`, which is null when there is no summary. Alongside it are `encrypted_content` and, optionally, a `signature` and a `tool_changes` array. The content block built from these four fields has the type `compaction`.